Room to grow is what reviewers check in the hand-written public API of the Anthropic SDK for Rust. Public structs must be able to take new fields and public enums new variants, options must not be positional, and caller-written trait methods or closures need a request or context type to grow in. A type from another crate may appear publicly if the repository's `CLAUDE.md` names it or a Cargo feature gates it. Anything else in these cases is "Important" according to REVIEW.md in anthropic-sdk-rust.